A solo attorney has just installed a legal plugin and wants to try it on a case before filling in any settings. With the `/claim-chart` skill in Anthropic's claude-for-legal repository, an unconfigured litigation-legal practice profile, meaning a `CLAUDE.md` that still contains `[PLACEHOLDER]` markers, prompts Claude to offer two choices. He can run `/litigation-legal:cold-start-interview`, which takes about 2 minutes, to configure the profile. Or he can say "provisional".

Provisional mode builds the chart on generic defaults: US jurisdiction, middle risk appetite, lawyer role and no practice-level playbook. Claude works from the matter's pleadings and the elements of the claims as pleaded. The reviewer note and every row of the chart carry a `[PROVISIONAL]` tag. The output ends by recommending the cold-start interview for results calibrated to his own practice.